**Q: I'm new to cloud scheduled tasks in Claude Code. Mine says the last run was blocked because it couldn't access something or a policy doesn't allow it. How do I tell which of the two it is?**

Rule out access first. The full warning under **History** reads "The last run was blocked because it couldn't access something it needs, or your organization's policy doesn't allow it." Start by checking that your GitHub access covers the repositories included in the task.

If your GitHub access does cover them, policy is the next thing to check. Ask an Owner of your Claude organization whether a policy blocks the task. Once a later run starts, the warning clears.